**Handling typos and unknown options in a slash command**

Mistyped or invalid arguments can get a helpful reply from a distributed Claude Code slash command. Typos such as "hlep" or "hepl" in `$1`, the first argument, lead to the help display. An argument that matches no valid option produces an error with suggestions, and the command then exits:

```markdown
if [ "$1" != "valid-option1" ] && [ "$1" != "valid-option2" ]; then
  ❌ Unknown option: $1

  Did you mean:
  - valid-option1 (most similar)
  - valid-option2

  For all options: /command help

  Exit.
fi
```

Both checks belong to the "Forgiving command" in `marketplace-considerations.md`, a command-development skill reference in anthropics/claude-plugins-official.